**Do I have to write down volume names by hand?**

*Question:* I've been burned before by a Compose stack in a new directory not seeing its old volumes. Upgrading self-hosted Claude Managed Agents, should I note the database and volume names manually and type them in somewhere?

*Answer:* A script in the new archive handles that. `compose/keep-names.sh` writes your database and volume names into `.env`, and that record is how the new stack locates your existing data. Run it from the old Compose directory while the old stack is up.

Order matters: the script goes first, and then `.env` is copied, together with `compose.config.yaml`, into the new archive's `compose/` directory. A copy of `.env` taken before the script ran wouldn't include what it recorded.